**What's the right way to fan out many Claude API calls over one big shared document?**

*I want caching to work, but waiting for the first call to finish completely would slow my pipeline down.*

You don't have to wait for it to finish. A Claude prompt cache entry becomes readable as soon as the first response begins streaming, so the first streamed token is your signal. For N requests sharing a cached prefix:

1. Send one request.
2. Wait for its first streamed token, not the whole response.
3. Fire the remaining N-1 requests.

Those N-1 requests read the entry that the first one just wrote. Launching all N simultaneously would have each pay full price, since none can read an entry that is still being written.